**Going deeper than a row of scores**

A status-table row can say that round 1 of an eval hill-climb moved the test score from 0.62 to 0.70, but a user may want to look behind that number. The claude-api skill's `/claude-api hillclimb` loop serves this need with a second artifact that is rebuilt in every round and meant for visual drill-down. That artifact is the HTML report, `report.html`. Because it is regenerated each time the table is updated, the two views of the app's tuning progress stay in step.